**Keeping control over each experiment**

A developer may prefer that nothing be evaluated until they have looked at the edit themselves. The `/claude-api hillclimb` loop, which repeatedly modifies a Claude-powered app and re-scores it on a fixed eval, supports this: it can present the diff with one line of reasoning and hold off until the developer agrees. Declining still leaves a trace, since the round is treated as reverted and `change.md` preserves the developer's explanation. The setting that enables this behavior is `approve_each_round`.